A senior analyst gets back a junior's front page with ten clipped bullet fragments and no argument. She wants a rule for how many points the page should make and how fully.

The report template in the earnings-analysis skill of the earnings-reviewer plugin (Anthropic's anthropics/financial-services repository) asks for 3-4 Investment Impact bullets on page 1. Each uses the ■ character, a bold header and a paragraph-length explanation.

The template's four examples show the intended topics. The first covers the results beat and what drove it. The second covers the year-over-year margin change in basis points (hundredths of a percentage point). The third says whether guidance was raised, maintained or lowered and what that implies. The fourth gives the rating and price target, under this header:

```
■ **Maintaining [RATING] with [raised/unchanged] $XXX price target**
```